A platform architect sketches the simplest design for an adaptive website, which is to call the strongest model every time a page loads, and asks why Netomi doesn't do that. CEO Puneet Mehta's reason is that the latency and economics of frontier models weren't designed for continuous reasoning at the speed and scale of the web. He said Netomi was bringing its Agentic Digital Experience (ADX) to one of the largest banks in the world, whose website alone receives more than 10 billion visits a year. Each visit produces a steady stream of signals as customers explore and compare options. Netomi therefore optimized when and how a frontier model reasons, so the model isn't working through the bank's entire business context every time something changes.